"Curate my dataset for training" and "Scaffold a new FiftyOne plugin" are the kind of plain requests a user types after installation. Other examples are "Evaluate my model predictions against ground truth", "Create an embeddings visualization of my dataset", "Find and remove duplicate images in my dataset" and "Run object detection on my dataset using a Zoo model". These natural-language prompts appear in the Claude marketplace listing for the FiftyOne plugin, whose dataset operations need `fiftyone-mcp`, the FiftyOne MCP Server, to be running.